# How to turn on brokered sign-in for Microsoft Foundry on Windows

These steps make Claude Desktop on 3P sign in to the Microsoft Foundry inference provider through Web Account Manager (WAM), the Microsoft Entra ID sign-in broker built into Windows.

**1. Check the devices.** WAM needs no installation, but it needs a work account to offer. Each PC must be Entra joined, Entra hybrid joined or Entra registered. If a Conditional Access policy requires a compliant device, the PC must also be marked compliant in Intune (or be hybrid joined), whichever the policy demands.

**2. Allow public client flows.** Open the Entra ID app registration that Foundry sign-in uses. Under **Authentication**, go to the **Settings** tab, find **Web and SPA settings**, and set **Allow public client flows** to **Yes**. Older portal versions place the control under **Advanced settings**. Entra ID needs it because a brokered token request has no client secret. This change comes on top of any API permissions that the feature needs.

**3. Register the redirect URI.** Still under **Authentication**, add this URI to the **Mobile and desktop applications** platform:

```
ms-appx-web://Microsoft.AAD.BrokerPlugin/APPLICATION_CLIENT_ID
```

Substitute the Application (client) ID of this same registration for `APPLICATION_CLIENT_ID`.

**4. Select the broker flow.** Set `inferenceFoundryAuthFlow` to `broker`.

The other inference sign-ins each have their own key, which takes the same value, `broker`:

| Sign-in | Key |
| - | - |
| LLM gateway single sign-on | `inferenceGatewayOidcAuthFlow` |
| Workforce Identity for Google Cloud's Agent Platform | `inferenceVertexWorkforceAuthFlow` |
| Amazon Bedrock identity provider (through a proxy) | `inferenceIdpAuthFlow` |

Those three can use the broker only when Microsoft Entra ID is the identity provider.